**`ANTHROPIC_FOUNDRY_BASE_URL` when the console's provider is Microsoft Foundry**

`ANTHROPIC_FOUNDRY_BASE_URL` in Claude Code's managed settings, beside a Foundry key (`ANTHROPIC_FOUNDRY_API_KEY` or `ANTHROPIC_FOUNDRY_AUTH_TOKEN`), is overridden by a sign-in when the Enterprise Admin Console's provider is Microsoft Foundry. Claude Code then refuses each Foundry request. One remedy is to replace the variable with `ANTHROPIC_FOUNDRY_RESOURCE`, set to the resource on the console's **Connection** page. The other is to leave it and enter the same address in **Azure AI Foundry base URL** on that page, with no custom request headers in either place.